Archived memory stores do not show up when the public beta Anthropic Terraform provider lists stores through `anthropic_beta_bedrock_memory_stores` with default settings. A configuration that needs them in its results has to switch on one optional Boolean, which is false unless set. That argument is `include_archived`, and the second block below turns it on.

```hcl
data "anthropic_beta_bedrock_memory_stores" "unarchived" {}

data "anthropic_beta_bedrock_memory_stores" "with_archived" {
  include_archived = true
}
```